# How to Reconnect to a Managed Agents Session in C#

A Claude Managed Agents session (beta, reached through `client.Beta` in the C# SDK) reports its progress over a server-sent event stream. That connection is not guaranteed to last for the whole turn. It can end early, it can throw, and a stall surfaces as `TaskCanceledException`. In each case, reconnect to the same session and do not send the user message a second time.

Do the first steps in this order. Open the new stream, then fetch the status, then read the history. A stream delivers only events that happen after it opens, so opening it first leaves no gap between the history and the live events.

```csharp
var events = client.Beta.Sessions.Events;

// 1. New stream first
using var stream = await events.WithRawResponse.StreamStreaming(session.ID);

// 2. Current status
var status = (await client.Beta.Sessions.Retrieve(session.ID)).Status;

// 3. Past events
var history = (await events.List(session.ID)).Paginate();
```

History items carry the same `.Value` types as streamed events. A pattern such as `case BetaManagedAgentsAgentCustomToolUseEvent call` therefore matches items from either place.

With the status and history in hand, decide whether there is anything left to read. Stop when the session is `terminated`. Also stop when its newest status event is an idle with a stop reason other than `requires_action` and no `user.message` or `user.define_outcome` follows it. In those two situations the new stream would deliver nothing that ends your loop.

For any other state, go through the complete history and answer the tool calls that are still waiting. Only then start reading the new stream with `stream.Enumerate()`, passing over every event whose ID you have already handled.